**When the CLI path leads to something that can't run**

A text file, a directory, and a file lacking execute permission all exist on disk, yet none of them can be launched as Claude Code. If the path that the Claude Agent SDK resolves lands on one of these, the launch fails, in Python and TypeScript alike. Repoint the path at the actual `claude` executable, verify its execute permission, and in TypeScript make sure the `cwd` directory is there. This is the typical story behind Python's `Failed to start Claude Code` and TypeScript's `exists but failed to launch` errors.